**Q: I remember the MCP tools spec saying structured content is "returned as a JSON object". What happened to that line?**

A: SEP-2106, a Model Context Protocol (MCP) proposal created 2026-01-06 and now Final, called for removing it. The proposal asked for three edits to the MCP tools specification concerning `structuredContent`, the structured field of a tool result:

1. Drop the statement that `structuredContent` is "returned as a JSON object".
2. Clarify that it can be any JSON value conforming to the tool's `outputSchema`.
3. Add examples that demonstrate array responses.

SEP-2106 itself is preserved as a historical record of the design as accepted, and it doesn't reflect later protocol changes. For authoritative requirements, check the current MCP specification and its changelog.